**Q: I'm SSH'd into a remote box running Claude Code. I type `/login`, finish signing in through the browser, and the terminal keeps saying "Waiting for authentication…". Is my account broken?**

The more likely explanation is the connection back to your terminal. This hang usually means the localhost callback is blocked, which is common over remote SSH, in devcontainers, and behind a strict firewall. Claude Code has a manual login flow for this case:

1. Copy the URL that Claude Code printed in the terminal.
2. Open it in any browser and complete the login.
3. Paste the code you get back into the terminal.